**Keeping a multi-step slash command easy to follow**

A user working through a multi-step Claude Code slash command should see numbered steps and their current position (clear progression), along with what has been done and what is still pending (progress indication). The workflow should offer decision points (user control), handle failures gracefully (error recovery) and avoid depending on implicit state (explicit state). Those five recommendations form the workflow design best practices in advanced-workflows.md, a reference file of the plugin-dev plugin's command-development skill in anthropics/claude-plugins-official.